**Q: I understand Claude Code can be deployed through our cloud provider instead of Anthropic's hosted service. Is that correct?**

That's correct. Claude Code has four deployment options: Anthropic Cloud (SaaS), Amazon Bedrock, Gemini Enterprise Agent Platform and Microsoft Foundry. The three cloud-provider deployments integrate with your existing IAM (identity and access management) configurations, and on AWS there is also CloudTrail logging. Network isolation is less definite: Anthropic says that VPC (virtual private cloud) isolation and private endpoints may be available through your cloud provider.